Apple's quarterly figures can be found under matching headings when every extraction follows one outline. That is how the sample output looks when Claude Haiku 5.5 reads Apple's 2023 statements as a sub-agent (a model call devoted to extraction): each Markdown report identifies the document, gives total net sales, breaks sales down by category and by reportable segment, addresses key contributors to the changes, and adds supplementary context. This shared numbered structure appears in "Using Haiku as a sub-agent", a Claude Cookbook recipe.